**Q: Our Claude API assistant sits idle while a person reads and replies. Would the longer cache lifetime help? A colleague says longer is always cheaper.**

Your use case fits, but your colleague's rule is wrong. The 1-hour prompt cache duration is meant for loops that wait on humans between turns. It costs more to write, though: 2x the base input price, against 1.25x for the default duration. The extra write cost is recovered only through the cache misses that the longer duration prevents.

If your users tend to come back after more than an hour, the 1-hour duration costs more than the default. Check the current pricing page for these multipliers before you calculate expected savings.